A Python developer building a study companion for nursing students wants repeated conversation history to be reused between calls, and wants to know where the switch goes in his SDK call. He has been looking inside the message dictionaries.

For automatic prompt caching, it goes one level up. In the Anthropic Python SDK, `cache_control` is a top-level argument of `client.messages.create`, and the Claude API then caches content through the last cacheable block:

```python
client = anthropic.Anthropic()

response = client.messages.create(
    model="claude-opus-5-6",
    max_tokens=1024,
    cache_control={"type": "ephemeral"},
    system="You are a study companion for nursing students.",
    messages=[
        {"role": "user", "content": "Quiz me on the chambers of the heart."},
    ],
)
print(response.usage.model_dump_json())
```

The final line prints the response's usage as JSON. A real prompt must meet the minimum token threshold to be cached. On Amazon Bedrock (`bedrock-runtime`) this top-level form returns a 400 error, so explicit breakpoints on content blocks are used there.